While reviewing a pull request, a tech lead sees that a teammate wants to send an extra beta header value on one credential lookup. She asks whether doing so would drop the values that are already being sent.

The lookup uses `anthropic_beta_vault_credential`, the data source in the Anthropic Terraform provider (public beta) that reads a credential stored in a vault. Its one optional argument is `betas`, a List of String holding values to send in the `anthropic-beta` header. These values are additions. `managed-agents-2026-04-01` is always sent, and the provider's own `betas` are sent as well.

```hcl
data "anthropic_beta_vault_credential" "lookup" {
  vault_id      = var.vault_id
  credential_id = var.credential_id
  betas         = var.extra_betas
}
```

Nothing is dropped, and the teammate doesn't need to list `managed-agents-2026-04-01` himself. If no extra value is needed, he can leave `betas` out.